**Choosing what to give Claude when generating synthetic test cases**

The Python helpers in the Claude Cookbook's synthetic test data notebook ask Claude to invent values for the `{{variables}}` in a prompt template. The entry point is `get_test_data(prompt_template, examples, custom_planning=None)`, and what you pass to it decides how much guidance Claude receives. The request itself is a meta-prompt, a set of instructions wrapped around your template by `format_prompt_template_for_synth_evals`.

*You have no sample values.* Pass an empty list. The formatter tests `if examples:`, so an empty list or `None` selects the meta-prompt that has no examples, and Claude works from the template and its variable names.

*You have sample values.* Pass them as a list of dictionaries that map variable names to values. A non-empty list selects the other meta-prompt, which shows them in an `<examples>` block. Claude is instructed to treat them as evidence of the statistical distribution they were drawn from. Its new case should come from that same distribution while being sufficiently different to provide additional signal.

*You want to control the reasoning.* Both meta-prompts ask Claude to write its own plan in `<planning>` tags. Supplying `custom_planning` substitutes yours. The text is added to the end of the user turn, after "Use exactly this plan instead of writing your own <planning>:" and before "Then output the <variables> block." The string must carry its own `<planning></planning>` tags, since the helper does not add them.

```python
template = "Write facts about {{animal}} on the subject of {{topic}}."
samples = [{"animal": "cat", "topic": "movement patterns"}]
plan = "<planning>\nUse a wild animal and a short topic.\n</planning>"

get_test_data(template, [])
get_test_data(template, samples)
get_test_data(template, samples, plan)
```

Examples and a custom plan are separate arguments and can be used together, as the last call shows.